A freight-booking software vendor runs Claude through several organizations, one on the Claude API and others on cloud platforms. Its operations engineer has drafted a checklist that repeats the same terms acceptance in every one of them.

The repetition is unnecessary when the organizations are linked in Anthropic's Verification Portal. The Platform Zero Data Retention terms, which a company accepts to get the list of end customers eligible for zero data retention (ZDR), are accepted a single time, in a linked organization that is on the Claude API. That acceptance extends to each linked organization that meets two conditions: it is not HIPAA-ready, and it is set to **Customer use**.

For an organization on a cloud platform, the engineer should ask the Anthropic account team to check the **Customer use** setting.